The portfolio-rebalance-review skill in Anthropic's Claude for Financial Advisors plugin lists forecasts as out of scope. The skill can run a performance comparison for a proposed allocation, but that comparison looks backward. In the skill's own words, it "says how a proposed allocation would have behaved over a period that has already happened; it never says how it will behave".